Which price list applies when the model that was asked isn't the model that answered? On the Claude Messages API, each model's own prices cover the attempt that it made. If Claude Opus 5.5 declines and Claude Opus 5 then replies, the first attempt falls under Claude Opus 5.5 prices and the second under Claude Opus 5 prices. This per-attempt billing is how server-side fallback, the beta feature requested with the `fallbacks` field, is priced.